A category manager at a food brand keeps his own spreadsheet of commodity prices. He knows that some of them should trigger a call to a supplier, yet nothing in his company's software makes that call happen. He wonders whether his situation is unusual.

Marek Paris, co-founder and CPTO of Duvo, suggests it is common. In Anthropic's case study on Duvo, he said of the retail and CPG (consumer packaged goods) industry: "There are dozens of high-value operational processes in this industry that have never had a proper system of action."

Duvo's explanation is that such work spans systems that don't connect, clean APIs are missing, and every exception needs judgment. Duvo builds agents on Claude that operate ERPs, supplier portals, spreadsheets and email through their actual interfaces. At Rohlik Group, they monitor commodity-linked prices continuously and start supplier outreach.